When a request to Claude involves Bitbucket, Goals, Projects, Teams, Focus or Talent, the additional tools for those Atlassian products are ones that Claude can discover on demand. For Jira, Confluence, Loom, Rovo Search and Teamwork Graph, Claude sees a core set of tools directly. This split between a visible core and discoverable extras is how Atlassian's Rovo MCP Server, the Atlassian connector in the Claude marketplace, is arranged.